The engineers at a game studio complain that marketing templates and a sales-data link from the desktop app now turn up when they work at the command line. Adaeze, the platform administrator, wants terminal sessions free of them.

The carry-over comes from Claude Desktop on third-party (3P) 20.24353.0 or later. Claude Code 2.1.359 or later in a terminal loads the user's skills and plugins from Claude Desktop when both use the same model provider and account. Unless the organization uses the Enterprise Admin Console, it can load remote managed MCP servers too.

Adaeze stops all of it by adding three keys to Claude Code managed settings:

- `syncClaudeAiSkills` set to `false`
- `syncClaudeAiPlugins` set to `false`
- `disableClaudeAiConnectors` set to `true`

The two sync keys take `false`, while the connector key takes `true`.